**Q: Brand-new key, made at our parent organization level, copied correctly, and sign-out says 401. What gives?**

Where the key was created is the likely cause. The Claude Enterprise Admin API's beta endpoint `POST /v1/organizations/users/{user_id}/sign_out` returns 401 for a key that was created for a parent organization and isn't bound to one organization. The other 401 causes are a missing key, an invalid key and a deleted key.

A `write:members` key works only in the organization it was created in, so each linked organization needs its own, created by that organization's primary owner. A scope problem looks different: a key without `write:members` gets 403.